**Fixing a rejected setting in a TypeScript agent**

A developer using the Claude Agent SDK in TypeScript may supply a setting that cannot be passed along to Claude Code. There is no need to guess which one is wrong, because the error text identifies it by name. The remedy is to find that named setting in `Options` and fix it there. The wording that signals this situation is `option can't be sent to Claude Code`.